Three deliverables come with a finished one-page company profile for pitch books and deal materials: a .pptx PowerPoint file holding the slide, an image preview that allows a quick review, and a summary listing the key data points that were included. Handing these over is the final step, Deliver Output, of `/one-pager`, the strip profile command in the Investment Banking plugin of Anthropic's anthropics/financial-services repository.